**Q: So I've got a chat page showing Claude's answer as it streams in, and right now I re-render on literally every chunk. Is that how people do it, or is there a better pattern?**

Consider buffering a few tokens before you render. A Claude API stream fires a `content_block_delta` event (an incremental content update) for each token or chunk, so rendering on every one can cause excessive DOM updates in a web UI. Collect several pieces of text, then update the page once for the group.

With the Anthropic TypeScript SDK, the `.on("text")` listener is a convenient place to fill that buffer, because it hands you only the delta string. Remember to render whatever remains in the buffer when the response finishes, for example after `finalMessage()` returns.